**Matching the model to the stage of a knowledge graph build**

Pulling entities and relations out of many documents into a fixed schema is volume work, so a fast, low-cost model suits it. Deciding which names denote the same entity, or summarizing, means judging evidence that conflicts from one document to another. Anthropic's Claude Cookbook guide on knowledge graph construction (March 23, 2026) therefore splits the work: `claude-haiku-5-5` for extraction and `claude-sonnet-5-5` for resolution and summaries, set in Python as follows:

```python
EXTRACTION_MODEL = "claude-haiku-5-5"
SYNTHESIS_MODEL = "claude-sonnet-5-5"
```